**Q: What exactly goes in the manifest to block mail deletion in Claude for Outlook? Ours already turns off `thumbs`.**

Open the manifest you deploy and search for `https://pivot.claude.ai/?`. For each URL that begins this way and has no `disabled_features` list yet, append:

```
&amp;disabled_features=mail.delete
```

It belongs at the end of the URL, or just before the `#` when the URL contains one.

Where a URL already carries `disabled_features`, as yours do, extend the existing list instead of adding the parameter again:

```
disabled_features=thumbs,mail.delete
```

One caution: a list from a bootstrap endpoint, your own Entra claims, or the Enterprise Admin Console replaces the manifest's list.